Error handling for Claude workspace rate limit updates should not treat an archived workspace like a missing one. An archived workspace falls in with invalid requests and gets a 400 error from the Rate Limits API. A workspace that doesn't exist falls in with a `rate_limit_id` that points at a group the workspace can't use, and both get a 404 error. These are the status codes of the Set Workspace Rate Limits endpoint, which isn't supported on Claude Platform on AWS.